Thousands of purchase rows land in the conversation whenever an art-supply retailer's analyst asks who spent the most, though only five names matter.

Programmatic tool calling on the Claude API moves that sorting into code. It requires code execution tool version `code_execution_20260120` or later and a tool with `"allowed_callers": ["code_execution_20260120"]`. Such a tool is exposed as an async Python function that takes one dict of arguments and returns the `tool_result` text as a string. A supported model such as `claude-opus-5-6` writes code like this:

```python
import json

rows = json.loads(await query_database({'sql': '<sql>'}))
top_customers = sorted(rows, key=lambda x: x['revenue'], reverse=True)[:5]
print(f'Top 5 customers: {top_customers}')
```

The script awaits the tool, parses the JSON, ranks rows by revenue and prints only the top five. Intermediate results are not loaded into Claude's context window. Claude receives the final output once the code finishes.